Suppose prompt caching is working well in a long Claude API chat, yet each turn still uploads everything said so far and the API handles it all again before the model starts. Caching does not remove that step. A message thread does, by letting turns after the opening one send only their new messages, and the client sees its first token sooner on those turns. It is no replacement for the cache, since the model continues to read the full conversation and a thread stores no cached prefix.